**What does the Cloudinary plugin for Claude actually let me do?**

The Cloudinary plugin, listed in the Claude plugin marketplace on claude.com, brings Cloudinary's media management platform into Claude. Once it is installed, you can upload images and videos, organize them, transform them and optimize them by asking in natural conversation. All of that happens inside the chat, so you do not have to leave the conversation to manage your media. The listing sums it up as using Cloudinary directly in Claude to manage assets, apply transformations and optimize media.